**What do the newest Claude Fable, Opus and Sonnet models run per million tokens in batch? And can I just pick Mythos 5.2?**

Batch API rates, which reflect the 50 percent discount for asynchronous processing, are as follows per MTok (million tokens):

| Models | Batch input | Batch output |
| --- | --- | --- |
| Claude Fable 5.2, Mythos 5.2 | $4 | $20 |
| Claude Opus 5.6, 5.5 | $2 | $10 |
| Claude Sonnet 5.6, 5.5, 5 | $1 | $5 |

Claude Mythos 5.2 isn't open to everyone. It has limited availability, restricted to organizations verified through one of Anthropic's verification programs, such as the Cyber Verification Program. To request access, apply to the program that covers your use case.